A regional manager for a gym chain presents her membership workbook at quarterly reviews, and the room goes quiet while people hunt along rows of figures for the good and bad quarters.

Claude can make the trends visible inside the file. She uploads the spreadsheet, with file creation enabled in settings, and asks for sparklines (tiny in-cell charts) or embedded charts beside the key metrics.

Claude Academy's inherited-spreadsheet example shows what to request. There Claude added a "Trend" column with line sparklines for customer counts, column sparklines for revenue, and line sparklines with high/low markers for margins, which pick out the best and worst quarters. It also added a "vs Q1'24" column for growth from that baseline quarter. Her audience can then see spikes and dips without reading each row.